Carmen wrapped a sample Claude script in a shell alias for her pottery-studio class booking site. The alias dropped her instruction, yet the script started working anyway and returned a general critique of the folder.

That is the built-in fallback in Anthropic's orchestration mode example, a Python program for the Claude API that has `claude-opus-5-6` spread substantive tasks over parallel subagents. `orchestration_mode.py` chooses its task like this:

```python
task = (
    sys.argv[1]
    if len(sys.argv) > 1
    else "Explore the current directory, then give a thorough review: what it does, "
    "code-quality issues, and concrete improvements."
)
```

With an argument, `sys.argv[1]` becomes the task. Without one, the default review runs. Carmen should make the alias pass her instruction as a single quoted argument. A missing argument does not stop the run, so the agents still execute unsandboxed, model-written bash commands in the launch directory.